Months after a feature shipped, a delivery manager is asked who proposed it, how the idea changed, and who said yes. He used to search old email and meeting notes for such answers.

Teams using Anthropic's AI-native SDLC playbook already hold this governance evidence. Each idea is captured with Claude as intent.md, a Markdown proto-spec, and committed to the intent home, its shared, version-controlled location. The committed file is the evidence: its author, timestamp, and full revision history are logged in the Git history of the intent home.

Approval belongs to the product owner. The accept or reject decision that determines whether the intent goes into Stage 2: Design is recorded as the merge or the closing review. The delivery manager reads the Git history for the author and revisions, then finds the merge that records acceptance.